**Q: On call tonight, and a teammate's Terraform run against Claude Managed Agents on Amazon Bedrock died with `Cannot tell whether the resource exists`. What order do I do things in?**

Start with the provider block, not the state file.

1. Check `aws_region`. Your AWS account must have Claude Managed Agents in that region.
2. Check `workspace_id`. It must name an Amazon Bedrock project that exists, either `default` or an ID starting with `proj_`. When the argument is omitted, the provider uses `default`.
3. Run the same command again.

The Anthropic Terraform provider leaves the resource in state after this error, so the rerun still knows about it. Hold off on `terraform state rm`. That command is appropriate only if the resource is gone, and this message doesn't establish that.